**Did the script fail? Reading the exit status**

A coding bootcamp's grader has Claude run student scripts. It currently scans Claude's prose for words like "error" to decide what failed, which misfires often.

Claude's code execution tool reports this in structured form. A shell command appears as a `server_tool_use` block named `bash_code_execution`, with the command in `input.command`. A `bash_code_execution_tool_result` block follows, and its `tool_use_id` equals the call's `id`. Its `content` has type `bash_code_execution_result` and four fields: `stdout`, `stderr`, `return_code` (0 for success, non-zero for failure) and `content` (captured files). In the Python SDK:

```python
for item in response.content:
    if item.type == "bash_code_execution_tool_result":
        result = item.content
        if result.type == "bash_code_execution_result":
            print(item.tool_use_id, result.return_code, result.stderr)
```

The inner type check matters because tool errors use `bash_code_execution_tool_result_error`. If Claude also calls a client tool alongside, the result arrives in a later response, after that tool's `tool_result` is sent.